Overnight regression runs are the habit at a public library's reference chatbot: multi-turn samples are submitted as one batch, and someone scans for errors in the morning. The developer plans to certify the Claude Sonnet 5.6 upgrade the same way.

That method would miss one class of bug. Claude Sonnet 5.6 applies a prefix check, which requires the system prompt, tools and earlier messages to be unchanged when a thinking block is sent back. An ordinary Messages API request that fails the check returns a "bound to a different conversation" 400 error by default. A batch item that fails it returns no error by default, and the API can drop the thinking blocks that failed. A clean morning report can therefore sit on top of code that edits history.

To verify that conversations are append-only, send the samples to Claude Sonnet 5.6 as regular requests outside a batch.